On her Mac, front-end developer Lena runs Claude Code with its sandbox turned on. She asks Claude to start her local dev server so she can look at a page, and the server fails because it can't bind its port. She wonders whether her project is broken or whether she has to switch the sandbox off entirely.

The setting to look at is `sandbox.network.allowLocalBinding`. Claude Code 2.1.281, dated September 23, 2026, improved its sandbox guidance on macOS for exactly this symptom: from that release, when a local dev server couldn't bind a port, Claude pointed the user to `sandbox.network.allowLocalBinding`. The improvement was described for macOS. If Lena never sees that pointer, `claude --version` shows whether her installation predates 2.1.281.